**Q: Why do Opus 5 and later have these safeguards? And is Anthropic doing anything about legitimate requests getting caught?**

The safeguards track capability. Claude Opus 5.6, Opus 5.5 and Opus 5 are more capable than Claude Opus 4.8 in many areas, and Anthropic set their safeguards in line with those gains.

On your second point, Anthropic continues to refine the safeguards so that they block fewer legitimate requests. That work includes fine-tuning the classifiers, which are the automated safety checks run on each request, to reduce false positives. It also includes factoring in a range of account trust signals. Feedback from users helps guide the effort.